An open-source maintainer prefers reading code to reading prose. While updating his Claude.ai connector, he wants to see the actual logic that decides which login-discovery addresses get tried, and he wants to know whom to ask if the migration stalls.

The draft announcement in the anthropics/claude-ai-mcp repository, which removes the path-aware discovery fallback for MCP (Model Context Protocol) servers without Protected Resource Metadata (PRM) effective January 8, 2026, covers both needs. It says the current authorization server metadata discovery logic can be found in the MCP Python SDK, in the modelcontextprotocol/python-sdk repository, in this file:

```
src/mcp/client/auth/utils.py
```

Its link points to lines 122 to 162 at commit `1a943ad085dac042ccb705ab0ca307cb5de7229b`. For questions about the change, or for assistance migrating an MCP server, the draft asks developers to open an issue in anthropics/claude-ai-mcp, so that is where he would post.